Would a hundred car dealerships mean a hundred workspaces? A developer of a Claude-based vehicle-listing writer fears so. She has been prefixing prompts with a dealer name, hoping that keeps their traffic distinguishable.

With Enterprise Frontier Safeguards (EFS), which approved companies can offer to customers in beta, a single workspace can carry many customers' requests. For that reason, each request carries the ID of a user profile.

A user profile is an API record. It lets Anthropic tell one customer's or one application's requests apart from the platform's own requests and from those of its other customers. For the listing writer, the user profile ID is what separates one dealership's calls from another's, and from the vendor's own, inside the shared workspace. Every request to the EFS workspace needs to carry one.